The live progress panel in a spreadsheet-cleanup tool is missing the assistant's earliest activity. In the Go code, the user's request goes out first, the panel is drawn, and only then does the program start listening.

That order is the cause. In Claude Managed Agents, a session's event stream uses server-sent events (SSE) and only delivers events that occur after the stream opens. Whatever happened between sending and listening does not come through it. The fix is the "stream-first" pattern: open the stream, then send the user message.

In the Anthropic Go SDK (`Beta` namespace), with `params` as the `anthropic.BetaSessionEventSendParams` holding the message:

```go
stream := client.Beta.Sessions.Events.StreamEvents(ctx, session.ID, anthropic.BetaSessionEventStreamParams{})
defer stream.Close()

if _, err := client.Beta.Sessions.Events.Send(ctx, session.ID, params); err != nil {
    panic(err)
}

for stream.Next() {
    current := stream.Current()
    _ = current // update the panel
}
```

`StreamEvents` now precedes `Send`, and the loop reads events afterward.